Ingrid approves each plugin release before staff receive it, so her Claude Desktop on 3P marketplace entry is pinned: its `ref` is a full commit SHA. Approved work lands on a branch called `release`, and she keeps a sticky note reminding herself which branch to check for new commits.

The `syncRef` field records that in the entry. For a pinned git source, `syncRef` names the branch or tag in which the in-app configuration window looks for a newer commit. This applies to Claude Desktop 20.24353.0 or later.

```json
{
  "source": "github",
  "repo": "acme-corp/claude-plugins",
  "ref": "a1b2c3d4e5f6a7b8c9d0e1f2a3b4c5d6e7f8a9b0",
  "syncRef": "release",
  "credentialKind": "userGit",
  "installationPreference": "auto_install"
}
```

Setting `syncRef` doesn't change which version devices get. New commits on `release` don't reach users through this field, and devices keep getting the commit in `ref`.